**I'd love to trace who talks to whom in a multiagent Managed Agents session. Do messages between threads show up as events, and can I see the other party?**

They do, and you can. In multiagent Claude Managed Agents sessions, a message that crosses from one thread to another appears through two event types. `agent.thread_message_sent` carries `to_session_thread_id`, which identifies the destination thread. `agent.thread_message_received` carries `from_session_thread_id`, which identifies the thread the message came from.

When building your trace, pick the field by event type: read the "to" id on sent events and the "from" id on received events. Keep both separate from `agent.message`, the event for the agent's text output.